Jonas volunteers on a library's catalogue app and is setting up a checklist in which nothing counts as finished at the start. He needs to know where that list lives, who makes it, and what it looks like.

Under the Default-FAIL contract in the anthropics/cwc-long-running-agents repository, where every criterion starts as failing until evidence has been opened, every feature is a row in a `test-results.json` file. Jonas creates this file himself in his project. It starts in this form:

```json
{ "feature-1": { "passes": false }, "feature-2": { "passes": false } }
```

Each feature begins with `passes` set to `false`. A `PreToolUse` hook denies any write to the results file unless the agent has first opened an evidence file with the Read tool.